A network administrator at a game studio kept adding host names one by one: writers wanted Claude to read public web pages, and programmers wanted commands to install packages.

For third-party (3P) deployments, Claude Desktop v20.3155.1 (2026-12-24) added entry forms to `allowedEgressHosts`, the list of hosts that Claude may reach. This entry lets chats and tasks open public pages:

```json
{"host":"*","tools":["WebFetch"]}
```

This one lets commands reach GitHub, npm and similar hosts:

```json
{"host":"$packageManagers","surfaces":["claude","code"]}
```

If the list holds no plain host besides such entries, the entry `"none.invalid"` keeps the rest closed. The administrator's new list had no plain host, so she added it. All devices must be updated before these entries are used.